**Method signatures and import paths for a Python desktop driver**

A call context and a typed input are the two things each tool method receives after `self` in a Claude Python SDK driver for the beta computer toolset. The annotations come from two places. Inputs such as `BetaComputerTypeInput`, `BetaComputerKeyInput`, `BetaComputerLeftClickInput`, `BetaComputerScreenshotInput`, and `BetaComputerCursorPositionInput` are under `anthropic.types.beta`. For `BetaScreenshotResult`, `BetaComputerCursorPositionResult`, the context type, and the base class, import from `anthropic.tools.computer`.

```python
from anthropic.tools.computer import (
    BetaAbstractComputerToolset20260801,
    BetaToolsetCallContext,
)
from anthropic.types.beta import BetaComputerTypeInput


class MyDesktop(BetaAbstractComputerToolset20260801):
    def type(
        self, context: BetaToolsetCallContext, input: BetaComputerTypeInput
    ) -> None:
        self.display.type(input.text)  # self.display is your own desktop wrapper
```